From the first submission to the day a listing is removed, a developer with a plugin or connector in Anthropic's directory for Claude works in one place. Checking a submission's status, releasing a new version, viewing usage, editing the listing, and delisting it all happen on the same site. That site is the directory's developer portal, at claude.ai/directory/manage.